A Python job that displays nothing live and only uses Claude's finished answer should still stream its request. Streaming brings timeout protection, and the Claude API Python SDK lets the caller skip event handling entirely. The pattern is to open the request with `client.messages.stream()` and collect the complete response from `.get_final_message()`.

```python
with client.messages.stream(
    model="claude-opus-5-6",
    max_tokens=64000,
    messages=[{"role": "user", "content": "Analyze this problem"}]
) as stream:
    response = stream.get_final_message()

print(response.content)
```